**Describing something an MCP server can read**

When a Model Context Protocol (MCP) server on the 2026-07-28 schema describes a known item that it can read, the minimum it has to supply is a URI and a name, both strings. It may add icons, a title, a description, a MIME type, annotations, a size and metadata, through the optional fields `icons`, `title`, `description`, `mimeType`, `annotations`, `size` and `_meta`. An object holding only `uri` and `name` already satisfies the required fields. The schema calls this type `Resource`.